The tool runner in the Anthropic SDK does not support async tools, the Claude Platform feature that lets a slow tool run in the background and report its result later. A developer who wants async tools therefore writes the loop by hand and calls the Messages API directly. The SDK still has a role in such a program: its client, for example `anthropic.Anthropic()` in Python, is what the hand-written loop uses to make its requests.